A genealogy app lets Claude search the web for old census and shipping records. Short lookups end normally, but deep family-tree requests return half a report, and the developer assumes that the app's own code is cutting them off.

The cause is on Anthropic's side of the Claude API. Web search and code execution are server-side tools: they run on Anthropic's infrastructure, and nothing executes in the app. When a request uses them, the API runs its own server-side sampling loop. That loop has an iteration limit, and a response that reaches it comes back with `stop_reason: "pause_turn"`.

The app should check `stop_reason` for that value and treat it as unfinished work. To continue, it appends the response unchanged to `messages` as an assistant message and sends another request, with a cap on how many times it resumes.